**Q: I'm building a small admin view for our Claude organization and want to show the requests people have made for higher spend limits. I believe the list comes back newest first. True, and how do I fetch just one?**

True. The organization API's list endpoint returns spend limit increase requests most recent first:

```
GET /v1/organizations/spend_limit_increase_requests
```

To retrieve a single spend limit increase request, add its ID to the path in place of the `spend_limit_increase_request_id` placeholder:

```
GET /v1/organizations/spend_limit_increase_requests/{spend_limit_increase_request_id}
```

Both are `GET` calls. An admin view can use the first for its overview of requests and the second when it needs one specific request.